**Some entries on the Auto mode tab won't let me edit them**

*In the Claude Code CLI, I opened `/permissions`, picked the Auto mode tab, and found that a few rules are locked. Also, where do my edits end up? I assumed the project's settings.*

The locked entries come from managed settings or from the `--settings` flag. Claude Code displays entries from those two places as read-only on the **Auto mode** tab, which is where you view and edit the classifier rules and `environment` entries that auto mode uses.

Your edits don't go to the project's settings. Claude Code saves every change you make on that tab to `~/.claude/settings.json`, your user settings file. Look there if you want to see what the tab wrote.